Anthropic's client SDKs (software development kits) and the ant CLI (command-line interface) received new major versions that send API version 2026-10-21 by default. The default belongs to those new majors, such as Python SDK 2.0.0, TypeScript SDK 1.0.0 and ant CLI 2.0.0. Anthropic's changelog entry summarizes the point by saying that the new SDK and CLI majors "send the new API version by default".